# Decision guide: when engineers step out of Claude Code's auto mode

As of Anthropic's August 7, 2026 article, auto mode is the default in Claude Code. A classifier judges each action and blocks those that look potentially harmful, which replaces asking the user to approve every command. Anthropic says this closes most of the gap between manual review, which bottlenecks long or parallel sessions, and skipped permission checks, which let prompt injection, scope drift and the occasional deleted production resource through. Two heavy users still switch modes for certain work.

**Is it your own coding work?** Kai Zhou, a staff software engineer at Nuro, stays in auto mode: "I use auto mode for 100 percent of my coding work." Most of the time he has three or four sessions running in parallel.

**Does the work touch other teams?** Zhou treats this as his exception. When Claude Code reviews a Pull Request on his behalf, he returns to interactive mode and reviews each one before it goes out.

**Are you tempted by bypass permissions?** Chad Kunsman of Gusto's AIT Cloud Engineering team wanted that mode's hands-off pace without the exposure of a bad prompt or a prompt injection slipping through. He called auto mode the better choice, citing its prompt injection protection and its check that actions line up with what was asked, and he called it far faster than permission prompts.

**Is the session working on production infrastructure?** For his most sensitive work, involving Terraform, AWS or direct POST calls against live APIs, Kunsman switches to accept edits and verifies each tool call by hand. His test: "You have to weigh the amount of time you're saving against what it could reasonably make a mistake on, and how catastrophic that would be."